**Q: What's the formula StockPilot uses to rank suppliers, and does the top score always win?**

The `supplier-selection` skill in Anthropic's StockPilot workshop scores each candidate supplier like this:

```
score = 0.5 × (1 − norm_price) + 0.3 × (1 − norm_lead_time) + 0.2 × reliability
```

Here `norm_price` and `norm_lead_time` are price and lead time min-max normalized to [0,1] across the candidates, with 0 as best, and `reliability` is on [0,1] with higher as better. Price carries a weight of 0.5, lead time 0.3 and reliability 0.2.

Claude picks the highest score, but that pick is not always final. Supplier-specific overrides are applied after scoring and can change it. When the `reorder-policy` skill has flagged the order as expedite, the score is ignored altogether.